# Troubleshooting: SSL certificate errors in Claude Code

**Symptom.** Claude Code prints a message that opens like one of these and then says what to fix:

```text
Unable to connect to API: SSL certificate verification failed (UNABLE_TO_GET_ISSUER_CERT_LOCALLY). The certificate isn't trusted. ...
Unable to connect to API: SSL certificate verification failed (SELF_SIGNED_CERT_IN_CHAIN). The certificate isn't trusted. ...
```

If the failure happens during `/login` or the startup connectivity check, the wording is different:

```text
SSL certificate error (UNABLE_TO_GET_ISSUER_CERT_LOCALLY). The certificate isn't trusted. ...
```

**Meaning.** Claude Code received a TLS certificate that it could not verify. The name in parentheses is the OpenSSL code.

**Older wording.** Before v2.1.361, the `SELF_SIGNED_CERT_IN_CHAIN` message opened with `Unable to connect to API: Self-signed certificate detected`. Before v2.1.273, both `Unable to connect to API` messages stopped at `Check your proxy or corporate SSL certificates` and included neither the OpenSSL code nor the `NODE_EXTRA_CA_CERTS` hint.

**Fix for a TLS-inspecting proxy or private certificate authority (CA).** When the message tells you to set `NODE_EXTRA_CA_CERTS` and you are behind either one, export your organization's CA bundle and point Claude Code at the file:

```bash
export NODE_EXTRA_CA_CERTS=/path/to/ca-bundle.pem
```

**Fix for `INVALID_PURPOSE`.** This code calls for reissued certificates. Ask your IT team to reissue any root or intermediate certificate that is not marked as a certificate authority or does not allow server authentication. Afterward, swap the old copies in your CA bundle for the new ones.

**What to avoid.** Do not set `NODE_TLS_REJECT_UNAUTHORIZED=0`, because it disables certificate validation entirely.